An operator at a seed-catalog company notices that one crop-variety research job stopped before delivering its report. The job runs on Claude Managed Agents with a spending ceiling, and the developer's first instinct is to start it over from scratch.

There is no need to restart. A session that shows `stop_reason: budget_reached` has paused because it hit its session budget, the dollar cap on that session's list cost. Raising the budget resumes the same session. Since amounts are in cents, moving from $5 to $10 means changing "500" to "1000".

The developer also wonders whether the other jobs share one pot of money. They do not: a Claude Managed Agents deployment applies the same budget to each session it starts, so every session gets its own cap of that size.